**Our team needs more time to migrate off a deprecated MCP feature. Can a maintainer just push the date back informally?**

No. Under the Model Context Protocol (MCP) feature lifecycle policy, altering a feature's original deprecation or removal takes a Specification Enhancement Proposal (SEP). An extension of the timeline counts as such a change. So does shortening it, known as expedited removal, and so does restoring the feature to the Active state. Your team can ask for the extension by writing a SEP and finding a sponsor for it, and the Core Maintainers then decide whether to approve it. For a restoration, the SEP supersedes the original deprecation SEP and documents the changed circumstances.